**So if I flip cross-matter context on in privacy-legal, every skill will start pulling from all my matters automatically?**

It is specified not to. According to the matter-workspace skill in the privacy-legal plugin of Anthropic's claude-for-legal repository, setting the `Cross-matter context:` flag in the practice-level CLAUDE.md to `on` permits a skill to read files across matter folders only when the user explicitly asks it to. The skill's example of such a request is "compare our position on liability caps across the last five vendor matters".

Even with the flag on, the default is to load only the active matter, meaning the one named on the `Active matter:` line, unless the user asks for a cross-matter view.